**Giving a Managed Agents agent new instructions in Python**

Suppose an agent in Claude Managed Agents navigates GitHub repositories and you want its answers to be shorter. Its standing instructions are in the system prompt, so you send new text through the `system` keyword, alongside a `version` keyword set to the version you currently hold. The agent's ID needs no keyword because it is passed positionally. All three go to `client.beta.agents.update` in the `beta` namespace of the Anthropic Python SDK. A concurrent update from another process causes this call to be rejected.

```python
# client = Anthropic(); agent was created earlier
updated = client.beta.agents.update(agent.id, version=agent.version, system="You navigate GitHub repositories. Be terse.")
```